A developer maintaining a hotel booking assistant has always configured two secrets on the Claude client: a long-lived API key and a bearer-style authentication token. After a dependency upgrade, the setup that worked for a year is rejected, and she wonders whether one secret has expired.

Neither secret needs to have expired for this to happen. In the Claude API SDK major versions that use API version `2026-10-21`, including C# v13, Go v2 and Java v3, an API key and an authentication token share one header. A client therefore holds exactly one credential. C# v12, Go v1 and Java v2 sent both when the client had both, each in its own header.

She should decide which secret the assistant needs and pass only that one. Passing two throws an `ArgumentException` in C#, makes `build()` throw an `IllegalStateException` in Java, and makes every request fail in Go.